**Planning a three-year grant**

Professor Lindqvist, a number theorist, is drafting a three-year proposal. His group pays nothing for most of its Claude seats today, and he is about to copy that zero into years two and three.

He shouldn't. On the Claude Team plan for scientists, the discounted Team subscription for verified academic and non-profit research groups, the rates of $0 for Standard seats and $15 per user per month for Premium seats run for 12 months from sign-up. After those 12 months, seats renew at the then-current price for this plan, meaning whatever the plan costs at that time.

Anthropic notifies workspace admins before the renewal happens. Lindqvist should check who holds the admin role in his workspace, since that person receives the notice, and leave room in the later budget years.